A shop foreman wants more from an estimate than a solid model. He needs to see how the part would cross his floor and what remains uncertain.

The closing steps of the path C2 build (model from drawing) in Claude for Manufacturing's rfq-to-quote skill supply that. Claude proposes setups and operations by machine class from the Plant context: which faces each setup reaches, the fixture note, which features each operation cuts, and outside processes as their own operations. Every assumption sits on the operation it belongs to.

Next come questions for the estimator: every inferred datum (one assigned from the dimension scheme), every assumption that changes the operation list, and every tolerance tighter than the plant has demonstrated on that process.

Cost-down ideas go in `cost_down_proposals`, which is internal and never goes to the customer.